**Q: Where do I switch on EFS now that we're approved through our vendor? I've been hunting around the Claude Console.**

Your steps are in the Verification Portal at portal.anthropic.com. After reading what getting access changes, open **Enterprise Frontier Safeguards** (EFS, in beta) under **Programs** and click the setup button shown, such as **Finish setup**. State whether each organization is for internal use or customer use, following the setup guide's definitions. Then confirm the program requirements and accept the terms.

Go carefully, since you can't reverse some choices yourself. These include linking another of your organizations, selecting **Customer use** and accepting the terms. Afterward, the vendor connects your bucket and key and turns on EFS in its product.